Silent token renewal, with a new prompt only after a failed renewal, marks one way of authenticating Claude Desktop on 3P with Amazon Bedrock. Users meet a sign-in page the first time they open the app and authenticate at their organization's identity provider, while a proxy calls Amazon Bedrock with its own AWS credentials. The approach is identity provider sign-in, set with `inferenceIdpOidc`.